**Q: Sometimes Esc in Claude Code's agent view drops me to my shell, and other times it puts me back in a chat. Why the inconsistency?**

The destination depends on how you got into agent view, the research preview screen that lists your background sessions. Normally, such as after running `claude agents` from your shell, pressing `Esc` returns you to the shell.

The exception is when you opened agent view by backgrounding a session, meaning you pressed `←` on an empty prompt inside a conversation. In that case `Esc` takes you back to that conversation instead. Your background sessions keep running while you're away and reappear when you next open agent view. Keyboard shortcuts may change during the research preview.